Response-inclusion control for web search on the Claude API arrived with `web_search_20260318`, and dynamic content filtering arrived with `web_search_20260209`. An application that needs neither can stay on `web_search_20250305`, because older and newer versions of this server tool are current at the same time. Anthropic's term for this relationship is capability-keyed: you select a web search version according to whether you need what it adds.